**Why are `name` and `email` missing from my Claude sign-in ID token?**

Each depends on a scope in your authorization request. With signing in with Claude (beta), the `email` claim, the address on the person's Claude account, appears only if you request the `email` scope. The `name` claim, their full name, needs the `profile` scope. Both scopes require `openid`, so a `scope` of `openid email profile` asks for everything here.

`name` has a second condition: the account must have a name. If you requested `profile` and the claim is still absent for some people, their accounts may simply have none. Write your code so that it handles an ID token with no `name`.